Two consecutive calls that know nothing about each other, with no remembered conversation and no context passed from the first to the second, are the defining behavior of a stateless agent interaction. Each call is a single turn that begins fresh. In the Claude Agent SDK for Python, the function that works this way is `query()`, consumed with an `async for` loop:

```python
from claude_agent_sdk import ClaudeAgentOptions, query

async for msg in query(
    prompt="What are the top AI startups?",
    options=ClaudeAgentOptions(model="claude-opus-5-5", allowed_tools=["WebSearch"]),
):
    print(msg)
```